Two colleagues at a logistics startup disagree about a notebook they plan to contribute. Rafael wants to feature a clever trick that happens to work on today's models, and Ingrid wants to wrap every call in layers of error handling.

The cookbook-audit skill in the anthropics/claude-cookbooks repository, which audits Anthropic Cookbook notebooks, sides with neither. Cookbooks are not simple tips and tricks: they don't teach "hacks" that only work for the current model generation, and they don't over-promise and under-deliver. Cookbooks are also not production-ready code. They showcase use cases and capabilities rather than production patterns, so excessive error handling is not required.

Rafael drops the trick in favor of an approach that does not depend on one model generation, and Ingrid trims the error handling so the use case stays visible.